**So once my MyChatBot agent is live, I can just ask Claude on a Friday how the week went and get real sales numbers? Am I understanding that correctly?**

Yes. With the MyChatBot connector, asking Claude how the shop did this week returns orders, revenue and the channels they came from. MyChatBot's listing names three other day-to-day checks. You can read any customer conversation, see your newest leads, and check what your AI sales agent has learned. All of this happens in the Claude chat, in plain English, without opening a dashboard.